Seven tools handle the document and signature work of one Claude marketplace extension. Three concern signature requests: `send_signature_request_on_lumin`, `get_signature_request_on_lumin_by_id` and `cancel_signature_request_on_lumin_by_id`. Two deal with documents, namely `upload_file_to_lumin` and `lumin_markdown2pdf`. The remaining pair, `get_lumin_user_information` and `get_workspace_list_of_user_on_lumin`, reach a user's profile and workspaces. All seven come with the extension called Lumin.